The Batch API gives Claude Sonnet 5.6 requests a 50% discount, and the reduction covers input tokens and output tokens alike. Applied to the model's base price of $2 per million input tokens and $10 per million output tokens, it works out to $1 for input and $5 for output per million tokens.